**Am I right that the judge in /math-proof:siege is warned when the rounds are about to end?**

Yes, in the last two rounds. The plan brief of the math-proof plugin's `siege` skill has a `{HORIZON}` placeholder that stays empty through round MAX_ROUNDS−2, where MAX_ROUNDS is the setting that caps the number of rounds. At round MAX_ROUNDS−1 the judge, the sub-agent that plans each round, reads: "So at most one further round can run after this one." At round MAX_ROUNDS it reads: "So this is the final round: whatever its queries return goes straight to the proof-writing steps, with no further round to act on it."